**When tool search finds a tool, does it replace the ones already loaded?**

*I pictured the Claude API's tool search tool rotating definitions in and out, like paging memory. If so, I'd expect my cached prompt prefix to be lost on each discovery.*

That picture is wrong on the mechanism. Tool search, the server-side tool that lets Claude discover tools from a large library without loading every definition into context, appends the schemas it discovers to the request. It doesn't swap them in. Because discovered schemas are added in this way, the prompt cache is preserved. Editing the `tools` array yourself is the thing that hurts: it alters the very front of the prompt prefix and invalidates the entire cache.